**Which hidden piece can be had by asking?**

To read the program that a Claude Managed Agents agent (beta) wrote for running many agents, ask the agent for it, because the code isn't displayed to the client. Two other things aren't shown either: what each thread hands back to that program, and the tool calls the agent makes when starting and managing its runs. These gaps make up the visibility limits of dynamic workflows.